**Q: One of my teammates says she revoked a particular session on her account. Would that leave a trace I can look up through the API?**

Yes. The Compliance API activity feed, `GET /v1/compliance/activities`, uses the type `session_revoked` to record that a user revoked a specific session. Filter for it like this:

```
GET /v1/compliance/activities?activity_types[]=session_revoked
```

The record has an `actor` and the optional fields `id`, `created_at`, `organization_id` and `organization_uuid`. A similarly named type, `session_share_revoked`, is a separate event that records a session share being revoked, so pick `session_revoked` when the question is about a user revoking the session itself.